Re-running `setup init` against the same output does not pile up extra MCP tunnels on Claude Platform (research preview): a tunnel ID stored in that output from an earlier run gets reused. A fresh tunnel is created when no ID is supplied and none is stored there yet. To attach to a specific existing tunnel instead, pass its `tnl_...` identifier, either through the `TUNNEL_ID` environment variable or through the `--tunnel-id` flag.